# How to send a first message with the Anthropic Rust SDK

Anthropic's Rust client library for the Claude API is the `anthropic` crate. It is a public beta: pre-release software under the Apache 2.0 license, with possible breaking changes that require you to update your code. Your agreement with Anthropic governs your use of the Claude API itself.

**1. Add the crate.**

```sh
cargo add anthropic
```

This command brings three default Cargo features. `rustls` gives the default HTTP client TLS through rustls, with aws-lc-rs as the crypto provider, and it enables `reqwest`. `log` forwards the crate's events to the `log` crate when no `tracing` subscriber is installed. The third default is `managed-agents`.

**2. Set `ANTHROPIC_API_KEY`.** `Client::from_env()` reads the key from that environment variable.

**3. Build the parameters and make the call.**

```rust
use anthropic::{
    Client,
    types::messages::{MessageCreateParams, MessageParam, Model},
};

#[tokio::main]
async fn main() -> anthropic::Result<()> {
    let client = Client::from_env()?; // reads ANTHROPIC_API_KEY

    let params = MessageCreateParams::new(
        Model::ClaudeOpus5_6,
        [MessageParam::user("Hello, Claude")],
        1024,
    );
    let message = client.messages().create(params).await?;

    println!("{}", message.text());
    Ok(())
}
```

The request types come from `anthropic::types::messages`, and `message.text()` gives the text of the reply.

**4. Handle failures.** The `?` above passes any error up to `main`. A failed call produces an `anthropic::CallError`, so a program that needs the API's status can replace that line with a `match`:

```rust
use anthropic::CallError;

match client.messages().create(params).await {
    Ok(message) => println!("{}", message.text()),
    Err(CallError::Api(e)) => eprintln!("the API returned status {}", e.status()),
    Err(e) => eprintln!("{e}"),
}
```

The `CallError::Api` arm covers errors that the API returned, and the last arm catches every other failure.